**Q: We don't want Claude in one particular Slack channel any more. If I disable it and then delete the channel from Claude Tag, that keeps Claude out for good, yes?**

It does not. In the Claude Tag beta API, Remove Slack Channel (`DELETE /v1/organizations/claude_tag/slack_channels/{id}`) is refused while `enabled` resolves to `true`, so you set `enabled` to `false` on the channel first. The removal then deletes the channel's own `enabled: false` together with its other stored settings. From that point the channel inherits its settings again, and Claude's next use of it can set it up anew with a new identifier. The `enabled` check is only a guard against removing a channel in use by mistake.